**Q: My professor calls on people without warning and I freeze every time. Is there anything in Claude's marketplace that could help me rehearse before class?**

The Law Student plugin has a skill for that situation, called `cold-call-prep`. A cold-call is the moment when a professor picks a student to answer questions in class. As the plugin's Claude marketplace listing describes it, the skill predicts the professor's likely questions and then drills them Socratically, by questioning the student. It also flags the places where the student is shaky, so the student knows what to re-read before class.